When placeholders look unfamiliar, or when it is unclear which tools are connected, CONNECTORS.md is the file to consult. For neighboring Zoom work, four skills are named as related: `start`, `setup-zoom-oauth`, `build-zoom-meeting-app`, and `build-zoom-bot`. Both pointers appear in plan-zoom-integration, the planning skill of the partner-built Zoom plugin that Anthropic's knowledge-work-plugins repository hosts on GitHub.